**Breaking changes versus behavior differences in Claude Opus 5.6**

Breaking changes and behavior differences are the two groups of changes between Claude Opus 5.5 and Claude Opus 5.6. A breaking change can stop code written for the older model from working, and most of them appear as API errors. A behavior difference can alter what an application does while the API returns no error at all. That second group spans effort, thinking summaries, model switches, accounts, compaction, context editing, tool calls, and the model's working style.